**Q: Isn't Claude's memory tool a beta thing? I was about to switch my whole C# call over to the beta namespace for it.**

Leave the call where it is. The memory tool is non-beta in the Claude API C# SDK, so it works with `client.Messages.*` and the types in `Anthropic.Models.Messages`. The class is `MemoryTool20250818`, and it goes into `Tools` wrapped in a `ToolUnion`:

```csharp
var message = await client.Messages.Create(new MessageCreateParams
{
    Model = "claude-opus-5-6",
    MaxTokens = 1024,
    Tools = [new ToolUnion(new MemoryTool20250818())],
    Messages = [ new UserMessageParam { Content = "Let's continue the migration plan." } ],
});
```

The constructor call takes no arguments and the declaration sets no properties.